Standing instructions for a Claude API request, known as the system prompt, are supplied from Ruby as an array of text blocks. Hash literals such as `{ type: "text", text: "..." }` are enough, thanks to the Anthropic Ruby SDK's type alias `OrHash`. The keyword needs care when typing: because a bare `system` would shadow `Kernel#system`, the argument to `client.messages.create` is `system_:`, underscore included.

```ruby
client.messages.create(
  model: :"claude-opus-5-6",
  max_tokens: 16000,
  system_: [{ type: "text", text: "Reply in short sentences." }],
  messages: [{ role: "user", content: "Solve: 27 * 453" }]
)
```